Claude 2.0 (`claude-2.0`), Claude 2.1 (`claude-2.1`) and Claude Sonnet 3 (`claude-3-sonnet-20240229`) were all retired on Jul 21, 2025. Claude Sonnet 3.5 followed on Oct 28, 2025, in both of its versions, `claude-3-5-sonnet-20240620` and `claude-3-5-sonnet-20241022`. The platforms covered by these dates are the Claude API, Claude Platform on AWS, Claude Models on Google Cloud (Anthropic managed) and Microsoft Foundry. Schedules on Amazon Bedrock and Claude Models on Google Cloud (Google managed) are set separately.